**Q: I'm new to Ruby and I get lost in long files. Does the Ruby LSP plugin for Claude Code have anything that makes code easier to read, as opposed to easier to write?**

It has three features aimed at that. The Ruby LSP plugin, which integrates the Ruby Language Server into Claude Code, offers semantic highlighting, inlay hints and folding ranges, and its Claude marketplace listing says that they help you read and understand Ruby code more effectively.

Semantic highlighting marks code according to its meaning. Inlay hints are small annotations shown within the code. Folding ranges identify regions that can be collapsed. Hover documentation is also included, and with the plugin enabled you can ask Claude Code "what does this class do."